**Q: If I enable IPv6 for the VM in Claude Desktop on 3P, does that change which hosts tools can reach? Should I add IPv6 addresses to the allow list?**

The key `workspaceVmIpv6Enabled` gives the workspace VM an IPv6 address on macOS and Windows, but it is not a network access control. `allowedEgressHosts` remains the setting that decides which hosts Claude's tools can reach. It works by host name and applies over either protocol, IPv4 or IPv6. It does not accept IPv6 addresses, so list hosts by name.

Review your own network as well: make sure it filters the allowed hosts over IPv6 the way you intend.